Looking up models on Claude Models on Google Cloud (Anthropic managed) takes no more than the read-only `roles/claude.viewer` role, and `roles/claude.user` and `roles/claude.admin` work too. A request for the list, `GET /v1/models`, is checked against the IAM permission `models.list`. Fetching a single model by its ID with `GET /v1/models/{model_id}` is checked against `models.get`.